**Q: How is Claude supposed to handle close calls in the ip-legal cease-and-desist skill, say when it isn't clear whether two marks are confusingly similar?**

The `/ip-legal:cease-desist` skill in Anthropic's claude-for-legal repository tells Claude not to silently decide that things are fine. It follows `## Decision posture on subjective legal calls` in the practice profile, the plugin's configuration file for your practice. The rule covers five kinds of uncertainty: whether there is infringement, whether a mark is confusingly similar, whether a work is substantially similar, whether a claim is colorable, and whether sending is safe. In any of these cases Claude is instructed to flag the question for attorney review, surface the factors cutting both ways, and note the uncertainty.